**Q: When is RAG worth building for a Claude application, and what decides whether it pays off?**

Retrieval augmented generation (RAG), which passes retrieved documents into the model's context window, can be particularly useful in three cases: the task requires up-to-date information, it requires domain-specific knowledge, or it requires explicit citation of sources. It helps by grounding the response in evidence and letting the model use information beyond its training data, which improves factual accuracy and reduces reliance on memorization. A transit help desk answering from this season's timetables is one example. The payoff depends on two things: the quality and relevance of the external knowledge base, and the quality and relevance of what is retrieved from it at runtime.